Someone who still wants Sonnet 4.6 in Claude or in Claude Code after December 2026 has access to it on a Team or Enterprise plan. Those plans were outside the change that took Claude Sonnet 4.6 out of the Claude model selector for Free, Pro, Max, and Ultra users and out of the Claude Code model list for Pro, Max, and Ultra users. A developer running Claude Code under a Team plan, for example, was unaffected by the December 17, 2026 removal.